**Route lookup: two steps, one input**

Route lookup in the MCP tunnel proxy (Claude Platform, research preview) uses only the incoming hostname. Step one looks for an exact match among the keys of `routes`. Step two strips the `tunnel_domain` suffix, the tunnel's base domain, and matches the subdomain that remains. The request path and query string have no effect on the choice, and the upstream MCP server receives both unchanged.